On a Sunday night, Andre looks at his week. His inbox is overflowing, his family moves across the country in the spring, his kids reject most meals, and his evening statistics class is getting hard. Somewhere behind all that is a wish to start his own business.

Claude 101, a course on Claude Academy, suggests bringing exactly these kinds of tasks to Claude, Anthropic's AI assistant. Claude can help sort out what matters in an inbox, build a timeline for a cross-country move, and plan a week of dinners for picky eaters. It can also give personalized help with a challenging class or help find a business idea. Andre can pick whichever item is most pressing, open Claude, and describe it in the chat.